**Product wants a long questionnaire for every new account. Is there a time limit when the account comes from someone adding our connector in Claude?**

Yes, there is. The authorization request that Claude sends your server lasts 30 minutes, so any sign-up steps for a new account should be short. Show them in the same browser session, which is where your server saved Claude's request.

If more than 30 minutes pass between saving the request and your final redirect, Claude refuses the redirect. In that case, don't redirect, and ask the person to connect again from Claude. Signing in with Claude is a Beta Service, and its behavior can change during the beta.